A university's shared AI gateway accepts only request fields on an approved list. A student building a research-notes tool trims old turns with her own code and wants to send `"drop_block"` to the Claude API, but the gateway gives her no way to select it.

Her need comes from preserved thinking. On Claude models with that feature, thinking in a kept turn fails the prefix check once the messages it followed are cut or summarized. Sending `"drop_block"` is one of the two remedies, and removing that thinking is the other.

The gateway's operators have two additions to make:

- Add `thinking.block_binding` to the allowed fields.
- Allow the `thinking-binding-controls-2026-08-01` beta in the `anthropic-beta` header.

Without these, users of a gateway that permits only known fields can't choose `"drop_block"`. Both the header and the setting should then be passed along as the caller sent them.